**When an archived federation issuer is missing from the list**

An archived federation issuer does not show up in a plain call to `GET /v1/organizations/federation_issuers`, the beta List Federation Issuers endpoint of the Claude API. That is the default behavior: archived resources are filtered out until the caller asks for them. To see archived issuers along with the others, add `include_archived=true` to the query string. The parameter, `include_archived`, is an optional boolean that is false when left unset.